One store directory that still holds files, isn't syncing, and outlasts its session points to a specific cause in self-hosted Claude Managed Agents sandboxes (beta). The worker behaves this way when the marker connecting a directory to its memory store has gone missing or been modified while files remain inside. Every store directory, such as `/mnt/memory/user-preferences/`, contains that marker, and it is meant to be left in place. Its filename is `.anthropic-memory-store`.